Task 2 of the initiating-coverage skill is titled Financial Modeling. The skill belongs to the equity-research vertical plugin in Anthropic's anthropics/financial-services GitHub repository, where vertical plugins bundle skills, slash commands and data connectors by financial-services vertical. Its Task 2 instructions direct Claude to do two things: extract a company's historical financials, and then build a comprehensive Excel financial model that includes projections and scenarios.